A robotics startup graphs each Slack thread handled by Claude Tag as a chain of speakers. Some incoming turns clearly came from a build bot or from another Claude session, and the developer has been guessing at senders by matching phrases in the text.

The Compliance API, available to Claude Enterprise organizations, records this in most cases. Other bots' Slack posts and messages from other Claude sessions can reach a Claude Tag session outside a person's turn. When you fetch the transcript from `/v1/compliance/apps/sessions/remote/{session_id}/messages`, most of them arrive with `role` set to `user` plus a `delivery` object, which describes how the message arrived and names the sender where one was recorded. Read `delivery` before assigning a speaker. Leave room for an unknown sender, because the object covers most such messages and a sender is not always recorded.